**Q: I hate categorizing my receipts after every trip. How is Brex's AI supposed to know what an expense was for if I don't type it in?**

It works from context. Anthropic's customer case study describes a Claude-powered Brex capability called conversational expense submission. The system analyzes contextual information such as calendar events, location data and spending patterns. From that, it automatically categorizes expenses and applies compliance rules without requiring manual input from the employee. The study says this new spender experience makes expense management nearly invisible to employees, turning it into a background process that increases compliance while eliminating administrative work.